Which workspaces an Anthropic telemetry destination covers, how its latest deliveries went, and how its traces are configured can all be read in Terraform, from `workspaces`, `delivery_health` and `traces` respectively. The same record carries a unique ID of the form `tdst_...` in `id`, a `display_name` that is null if none was set, plus `created_at`, `updated_at`, `endpoint_url`, `header_names` and `state`. All ten are read-only attributes on each item that the Anthropic Terraform provider's `anthropic_telemetry_destinations` data source returns.